**What retail leaders weigh when adopting AI**

Fragmented systems make AI integration complex, customer privacy has to be considered, brand voice and quality standards have to be maintained, and many organizations must build AI capabilities without deep technical expertise. Against those four challenges stand four benefits: significant productivity gains, more efficient inventory that reduces markdowns, personalization that raises conversion and lifetime value, and more efficient customer service and content creation. This balance of challenges and benefits comes from Anthropic's Enterprise AI Transformation Guide for Retail.